`/code-review` is the slash command for the code-review skill in the Engineering plugin of Anthropic's knowledge-work-plugins repository. Its usage line takes a pull request (PR) URL or a file path:

```
/code-review <PR URL or file path>
```

The skill's front matter gives a slightly wider argument hint that also mentions a diff:

```
argument-hint: "<PR URL, diff, or file path>"
```

When the command arrives with no specific file or URL, the skill instructs Claude to ask what to review.